**Old cache markers pile up in a saved history**

After ten turns with the last block of each marked for caching, your local copy of a Claude API message thread (beta) holds ten markers. During the thread none of them could be shifted or withdrawn, since continue requests can't resend earlier messages. Replaying that copy untouched in a new create request would exceed the cap of 4 that applies to requests with `thread`. Clear the markers from the earlier messages and leave one on the final block. The markers in question are hand-placed `cache_control` breakpoints.